A designer laying out the sign-in screen for a hotel-room television asks what a guest must actually see, given that typing with a remote is slow and the set cannot open web pages. In step 2 of Zoom's Device Authorization Flow, the device shows just two things: the `verification_uri` to visit and the short `user_code` to enter there. The guest does both on a phone or computer, so the television needs no browser.

The Zoom plugin's OAuth flows guide, in the anthropics/knowledge-work-plugins repository, prints them after calling `requestDeviceCode`, its function that POSTs to `https://zoom.us/oauth/devicecode`:

```javascript
const { device_code, user_code, verification_uri, interval } = await requestDeviceCode();

console.log(`\nGo to: ${verification_uri}`);
console.log(`Enter code: ${user_code}\n`);
```

With the guide's sample values, the guest goes to `https://zoom.us/activate` and enters `ABC-DEF`.